**The payment call that comes before the approval**

An approval is still pending, yet Claude's next response calls the payment tool. This order of events can happen when the approval step was answered with a running result, which reports the work as unfinished and lets the conversation continue. The same goes for a deploy requested before a check has passed. Your own code has to enforce the approval or check. It's a risk that comes with async tools on the Claude API, on any model that supports them.